"Switch to a CA that setup added" names a repair for MCP tunnels in Claude Enterprise, and it has two entry conditions. The install must have worked earlier, and an Owner (Owner or Primary Owner) must find that setup added a new certificate authority (CA) under **Certificates** on the tunnel's page in claude.ai. Both being true means the stored CA was lost. A research preview tunnel, such as one whose page shows a **Beta** badge, can use this repair only on release 3.0.0 or later.